Growers who use a soil-sensor dashboard want their Claude agents to query field readings through the vendor's MCP server. The vendor's stopgap is one long-lived token per farm, shared by all of that farm's agents, so its logs cannot show which agent made a call.

Workload authorization grants fit this case. With them, an agent in Claude Managed Agents obtains an access token for a third-party MCP server under its own identity. Anthropic sends a grant, a short-lived signed JWT naming the agent and its organization, to the vendor's OAuth token endpoint. The vendor's authorization server verifies the grant and answers with an access token for the MCP server.

The feature is in beta and is available by request. To test its server, the vendor asks for access at https://claude.com/form/workload-authorization-grants.